The skill file for `daily-production-report`, part of the Claude for Manufacturing plugin, opens by describing the manual work it takes on. According to that file, every plant runs a morning production meeting, and somebody spends 60 to 90 minutes before it assembling the same report by hand out of the same four or five exports. The file then says of the skill's output, "This is that report."